Claude for Excel, Claude for PowerPoint, Claude for Word, and Claude for Outlook are the four add-ins of Claude for M365, and they share conversation state. As a result, what Claude does in one Microsoft 365 app is informed by what happened in the others. For example, Claude's work on slides in PowerPoint can be informed by what took place with Claude in Excel.